**Retrieving one role by its ID in the Claude Compliance API**

When only one role in an organization is of interest and its ID is known, the Claude Compliance API can return that role alone. The request is a GET whose path names the organization through `org_uuid` and then the role through `role_id`:

```
GET /v1/compliance/organizations/{org_uuid}/roles/{role_id}
```

This single-role lookup is named Get Compliance Role, and it sits alongside List Compliance Roles in the Roles reference.